**Our internal client always treats `anthropic-version` as mandatory. Is it required when validating an external key, and what value should I send?**

On the Validate External Key endpoint of the Claude API's beta organization API (`POST /v1/organizations/external_keys/{external_key_id}/validate`), the `anthropic-version` header is an optional string, so this endpoint does not require it. The reference curl examples do include it, with the value `2026-10-21`, both for `api.anthropic.com` and for Google Cloud (Anthropic managed). If you want your request to match those examples, add this header:

```
anthropic-version: 2026-10-21
```

In curl, that is `-H 'anthropic-version: 2026-10-21'`.